Priya maintains a nightly script that asks Claude to run her team's tests and repair failures. One morning the log shows that several shell commands were refused, and nobody was at a keyboard to approve them.

Her script uses `claude -p`, Claude Code's non-interactive form, with no permission mode set. A permission mode decides which actions Claude takes without asking. In Claude Code v2.1.302 or later, `claude -p` and Agent SDK runs with none set start in Manual mode, which appears as `default` in SDK options and settings. Any call that needs approval is denied unless one of four things approves it: an allow rule, a hook, a `canUseTool` callback, or `--permission-prompt-tool`.

Priya can add allow rules that list the calls to approve in advance, or start the run in auto mode with `--permission-mode auto`, where a classifier model reviews the calls.